Printing Claude's text and the tools it calls from a PHP application comes down to checking each content block's class. `instanceof BetaTextBlock` identifies text, read from `$block->text`, and `instanceof BetaToolUseBlock` identifies a tool call, named in `$block->name`. The messages come from `foreach ($runner as $message)`, where `$runner` is the Claude API PHP SDK's tool runner (beta), obtained from `$client->beta->messages->toolRunner`. The two tool variables hold previously defined `BetaRunnableTool` objects.

```php
use Anthropic\Beta\Messages\BetaTextBlock;
use Anthropic\Beta\Messages\BetaToolUseBlock;

$runner = $client->beta->messages->toolRunner(
    maxTokens: 1024,
    messages: [['role' => 'user', 'content' => "What's 15 + 27?"]],
    model: Model::CLAUDE_OPUS_5_6,
    tools: [$getWeather, $calculateSum],
);

foreach ($runner as $message) {
    foreach ($message->content as $block) {
        if ($block instanceof BetaTextBlock) {
            echo $block->text, "\n";
        } elseif ($block instanceof BetaToolUseBlock) {
            echo $block->name, "\n";
        }
    }
}
```